**Why a new server is flagged instead of connected**

Hana, a QA lead, adds a hosted bug-tracking tool to Claude Code and finds it marked as waiting on her rather than ready. She wonders whether she mistyped the address.

The flag comes from the status code the tool returned. Claude Code marks a remote MCP server, an external tool connected over the Model Context Protocol, as needing authentication when it responds with `401 Unauthorized` or `403 Forbidden`. Hana has never signed in to this server, so either code flags it in `/mcp`, where she can complete the OAuth flow. She runs `/mcp` and follows the login steps in her browser.

Other cases look different. If a server rejects an `Authorization` header she configured herself while connecting, she sees a failed connection with no OAuth fallback. A claude.ai connector isn't flagged when the `401` comes from claude.ai rejecting her session token.